Does your cluster use a pod, service or node range that lies outside `10.0.0.0/8`, `172.16.0.0/12`, `192.168.0.0/16` and `100.64.0.0/10`? The sandboxes chart of self-hosted Claude Managed Agents on Kubernetes blocks those four ranges on its own, but any other cluster range has to be listed when sandboxes have public internet access. So does the cluster's API endpoint, written like `203.0.113.10/32`, because its address is usually public. Both kinds of entry go in `egress.clusterCIDRs` in `cma-values.yaml`.